Two outcomes are easy to misread when you attribute Claude requests to end customers from a Google Cloud project. A `400` can mean that the identifier you sent was malformed. No error at all tells you less than it seems to, because the request can succeed while the identifier matches none of your profiles. Both behaviors describe how Claude Models on Google Cloud (Google managed) treats the user profile ID in the `anthropic-user-profile-id` header, which SDK clients such as `AnthropicVertex` send when you pass the ID in the user profile argument.